# How to rename a federation rule and edit its description with the Claude API

A federation rule maps an external OIDC identity to an Anthropic access token. Its label and description can be changed with a partial update sent to `POST /v1/organizations/federation_rules/{federation_rule_id}`.

1. Find the ID of the rule. It goes in the URL as `federation_rule_id`.
2. Choose the new `name`. This is a slug made of lowercase letters, digits and hyphens, between 1 and 255 characters long. It has to be unique in your organization, and a name that is already taken returns 409.
3. Decide what happens to `description`. A string of up to 2000 characters replaces the old text. Leaving the field out keeps the current text. Sending `null` clears it, and the field is then stored as an empty string.
4. Send the request. Here `$ORG_ADMIN_TOKEN` holds an OAuth access token with the `org:admin` scope.

```bash
curl https://api.anthropic.com/v1/organizations/federation_rules/$FEDERATION_RULE_ID \
    -H 'Content-Type: application/json' \
    -H 'anthropic-version: 2026-10-21' \
    -H "Authorization: Bearer $ORG_ADMIN_TOKEN" \
    -d '{"name": "prod-deploy-pipeline", "description": "Deploys from CI"}'
```

5. Check the returned `FederationRule` object for the new values.

One case needs an extra field. Rules on the well-known shared issuers (GitHub Actions, GitLab, Buildkite, Terraform Cloud and Google) must constrain tenant identity, and the API checks this again on each update. If the `match` stored on such a rule does not yet constrain tenant identity, a request containing only `name` or `description` is not enough. The same request must also carry a conforming `match`, for example one that uses a tenant-pinning subject prefix such as `repo:YOUR_ORG/...`.